For three months, Hana was the only person at her language-tutoring startup working with the Claude API. Now a second engineer and a curriculum designer have joined. Her stopgap has been to share her screen on video calls while they tell her what to type, which wastes an hour of her day whenever they have an idea to test.

The fix is to add both colleagues to the team in the Claude Console. An organization building with the Claude API adds users to its team there, in the same Console account that it created to get API access. Hana doesn't need to look for a separate tool to do this. The Claude Console is also the place for creating API keys, setting up billing, and experimenting with Claude on the Workbench.